After asking Claude to work with her booking system, a yoga studio owner learns that a ready-made link already exists, and she asks whether they should keep looking for other options. Under the build-connector skill in Anthropic's Small Business plugin, the search ends there. The skill's discovery file covers two checks in its first section: `ToolSearch`, for Claude native connectors already configured in the session, and the MCP Registry, for MCP servers in the open ecosystem. If either turns up a match, the file says that is the answer. Guiding the owner through connecting it is the whole job, and the file calls this the best outcome. The next section, the search of Zapier connections, follows only when neither check finds a match.